What is Claude Science supposed to be for? I keep seeing the name but can't tell if it's a model or an app.

Anthropic describes Claude Science as the AI workbench for every stage of scientific research. The problem that it targets, in Anthropic's account, is fragmentation: a scientist's work is scattered across dozens of disconnected tools, databases and compute environments, and every transition between them is where time and context are lost. Anthropic calls this toil and says that Claude Science is built to solve it. The stated scope is the whole course of scientific research rather than a single step of it.